**Q: If I change the domain allowlist on a Managed Agents session that's already underway, does it kick in there, or only for new sessions?**

It takes effect in that same session. In Claude Managed Agents (beta, header `managed-agents-2026-04-01`), domain filters are per-tool web settings, and updated `allowed_domains` and `blocked_domains` values hold for the remainder of the session. Java and PHP name them `allowedDomains` and `blockedDomains`, while C# and Go use `AllowedDomains` and `BlockedDomains`.

The update is session-local, so the underlying agent's own filters stay as they were. You make the change by updating the session's `agent.tools`, which requires an `idle` session with no open workflow run. That update replaces the whole `tools` array, so include every tool that you want to keep.